**RPM cap for `count_tokens` on Start vs. Build vs. Scale?**

Each step up doubles the allowance. RPM stands for requests per minute, and for the Claude API's token counting endpoint (`messages/count_tokens`) the limit follows your usage tier:

| Usage tier | Requests per minute (RPM) |
| --- | --- |
| Start | 5,000 |
| Build | 10,000 |
| Scale | 20,000 |

As a worked case, a job that makes 8,000 counting calls a minute is over the limit on Start but fits on Build, and one that makes 15,000 a minute needs Scale. The calls themselves are free on every tier. These figures cover token counting only, since message creation has its own independent rate limit. Higher limits can be requested if your tier's figure is too low.